An architecture studio's chat bot posts a line whenever a colleague's document or artifact shows up in Claude activity. Lately the messages read "Priya worked on ''," and re-importing August's records yields the same blanks.

The bot reads the Compliance API Activity Feed, the stream of recorded activities. On September 24, 2026, the feed stopped returning file names, project document names, and artifact titles. From then on, `filename` and `title` were always empty or omitted on file, project document, and artifact activities. This included activities recorded before the change, which is why re-importing older records does not help.

The fix is a second step: take the ID on the activity and look up the name or title by that ID, using a Compliance Access Key with the `read:compliance_user_data` scope. The bot should also handle both an empty field and a missing one.